**What happens in the Computer Toolset Quickstart if the VNC server hangs, or if the model asks for a very long wait?**

The example driver in anthropics/claude-quickstarts guards against neither. It puts no bound on the `wait` tool and sleeps for whatever duration the model asks. When the VNC server stops answering, a screenshot waits 10 seconds and then fails, and every later screenshot fails too. There is no recovery in place: you reconnect by building a new driver. Both gaps are on the README's list of what the example leaves out. The README says a production driver needs most of that list, and that the Anthropic SDK's computer toolset guide covers each part.